**Q: Our team spends hours checking docs against checklists. Is there anything in Slack that can do that with Claude?**

Claude Tag can. It is the Claude you mention as `@Claude` in a Slack channel, and it reviews documents stored in a connected tool against a checklist or policy, then posts its findings in the thread where you asked.

There are five common ways to use it for review work. You can check a single document against a checklist, review a batch of documents against a policy, work through a filing list item by item, compare a revised draft with what a past review found, or schedule a weekly sweep of newly added documents. The channel needs a knowledge and docs connection such as Google Drive, Notion, or Confluence.